Verification comes last, after access has been granted, and access is granted only after the account has been identified. An admin who wants an AWS account, Google Cloud project, or Azure subscription linked therefore works in this sequence: identify the account, grant verification access, verify. Until verification succeeds, the attempt is saved only in that admin's browser, so other admins see the account as not linked. These three stages make up the setup of a linked cloud account in Anthropic's Verification Portal.